**Claude Tag scopes**

A Claude Tag scope is a level at which Claude Tag settings exist. There are three, from nearest to broadest:

1. The Slack channel
2. Its workspace
3. The organization's Slack defaults

Two kinds of channel can have one more level: a code channel, meaning one started from another channel, and a channel shared across an Enterprise Grid. These levels determine inheritance for the Claude Tag API, a beta for Claude Enterprise organizations only.